Weighing options for infrastructure, architecture and pipelines is something Mark Mollenkopf does by talking aloud with Claude. He leads software engineering at Mid-Ohio Food Collective, where business analysts have a different purpose for the same kind of spoken exchange: converting their field observations into prototypes. In Anthropic's case study of the Ohio food bank, Mollenkopf counted this among the "game-changing" ways his team uses Claude. The feature he meant is Claude voice mode.